**Four needs, four web tool settings in Managed Agents**

Developers who tune an agent's web access in Claude Managed Agents (beta header `managed-agents-2026-04-01`) can match each need to one field. Confining a tool to chosen hosts is done with `allowed_domains`, and shutting particular hosts out is done with `blocked_domains`; both work on `web_search` and on `web_fetch`, one list per entry. Capping fetched page content calls for `max_content_tokens`, which belongs to `web_fetch` alone. Localizing results calls for `user_location`, which belongs to `web_search` alone. All four are written in the agent toolset's `configs` entries, next to `enabled` and `permission_policy`.